**An error in the middle of a live response**

Kwame runs the backend for a language-tutoring app that shows Claude's replies as they are generated. Now and then a reply breaks off, yet his monitoring, which watches for HTTP status 529, records nothing. He has been telling learners to refresh the page.

Streaming in the Claude API reports this condition in a different form. According to the reference answers in the Claude Cookbook's Retrieval Augmented Generation guide (July 2, 2024), a streaming response can deliver an error event named "overloaded_error" during periods of high usage. In a non-streaming context, the same condition corresponds to HTTP 529. Kwame's stream handler therefore needs to inspect incoming events for "overloaded_error" and treat it as the counterpart of the 529 status that his non-streaming code already recognizes.